**Identity settings that the seat rename does not touch**

When Anthropic changes a Claude Enterprise organization's seats from Standard and Premium to Claude Enterprise, some identity settings carry on exactly as configured. They are set at the level of the organization, and the rename of seat types has no effect on them. Users may still be unable to access Claude while the migration is in progress, and SCIM group mapping labels may need updating. The two settings that remain completely unaffected are single sign-on (SSO) configuration and domain verification.